**How should several agents split a PR review?**

*When one Claude Code session reviews my PR, it fixates on one category of problem. How do I get broader coverage with an agent team?*

Assign every teammate its own angle on the same pull request, so their work doesn't overlap. A lone reviewer tends to drift toward one kind of issue at a time, whereas independent domains each get thorough attention simultaneously:

```text
Spawn three teammates to review PR #142:
- One focused on security implications
- One checking performance impact
- One validating test coverage
Have them each review and report findings.
```

Once all three are finished, the lead (the coordinating session) combines their findings. Agent teams are experimental; enable them with `CLAUDE_CODE_EXPERIMENTAL_AGENT_TEAMS=1`.